**When the provider doesn't review Auto mode actions**

Switching to a provider and model that run the review is the fix when Claude Desktop's gateway provider won't judge Auto mode actions. A temporary alternative is turning off **Server-side Auto mode checks**, which is an option only until Claude Code's built-in safety check ends on February 16, 2027, at 18:00 UTC. The diagnostic report tells the two causes apart on its `no_verdict` line. A provider that has switched the review off yields `server_unavailable_disabled`, and one that doesn't offer it for the model or key in use yields `server_unsupported`.